An agent at a game studio has to find every level file that mentions a retired character. Marcus, who wrote the Model Context Protocol (MCP) client, lists all the server's resources, reads each one and scans the text himself. He hoped the server's resource templates would spare him that loop.

Resource templates serve a different purpose: they describe the URIs a server accepts. What Marcus wants is server-side search, which the charter of the MCP Filesystems Working Group plans to investigate as something that goes beyond templates. The idea is search and glob matching evaluated by the server, so a client can find content without listing and reading every resource.

Together with scoped listing and directory traversal, this work covers how a client discovers content on a server. It is a topic of investigation in the charter, so Marcus has no standard search method from this group to call yet.